Noor inherited a gateway deployment from a colleague who left. Developers report sluggish replies in Claude Code, and she doesn't know how many simultaneous requests each container is allowed, or whether any container is hitting that ceiling.

The operational log of Claude apps gateway answers both questions through two search strings:

* `upstream requests:` appears in a startup log line that shows the concurrent upstream request limit in effect. The default is 256 per replica, where a replica is one running copy of the gateway.
* `client requests are open` appears in a warning that a replica logs while it has more requests open than the limit.

The warning is written at most once a minute, so Noor shouldn't read the number of warnings as a count of delayed requests.